**Worked example: four prices for one catalog rewrite**

A retailer wants every product page rewritten from its current text and photos. Claude Opus 5 suits the input, since it reads text and images and writes text. The job totals 40 million input tokens and 12 million output tokens. Prices below are per million tokens (MTok).

**Claude Opus 5 at base price.** Input is $5 / MTok and output is $25 / MTok.
40 × $5 + 12 × $25 = $200 + $300 = **$500**.

**Claude Opus 5 on the Batch API.** Batch requests take 50% off input and output alike, which gives **$250**.

**Claude Opus 5.6 at base price.** The newer model charges $4 / $20. With the same token counts, 40 × $4 + 12 × $20 = $160 + $240 = **$400**, or **$200** with the batch discount.

Price is one of several differences. Claude Opus 5 has adaptive thinking (the model decides how much to think, steered by effort), a default effort of `high` and a May 2026 knowledge cutoff. On Claude Opus 5.6, adaptive thinking is always on, effort defaults to `medium`, and the cutoff is Oct 2026.

**Size check.** Both models offer a 1M-token context window and 128K output tokens on the synchronous Messages API. If one request had to return more, Claude Opus 5 can produce up to 300k output tokens on the Message Batches API, a beta that needs the `output-300k-2026-03-24` header. The header also covers Claude Opus 5.5, Sonnet 5.5, Sonnet 5, Haiku 5.5, Opus 4.8, Opus 4.7, Opus 4.6 and Sonnet 4.6. Claude Opus 5.6 is not named among them.